Cowork (local mode) takes its managed settings only from the computer it runs on. That is why an organization using Claude Code's example HIPAA settings must not drop the per-computer file when it also manages settings from the server. The HIPAA settings example README in the anthropics/claude-code repository asks for both: leave the file on every computer, and have an Owner enter the same keys in server-managed settings.